Three months into an AI rollout, a nonprofit's operations head has to report which teams use it and which workflows stuck. She has anecdotes but no numbers.

Claude Cowork activity appears in two places. The admin dashboard shows Claude Cowork sessions and active users across various date ranges, which covers a quick adoption summary. The Analytics API goes deeper. It provides per-user Claude Cowork activity, skill and connector invocations, and DAU/WAU/MAU (daily, weekly and monthly active users) alongside existing Chat and Claude Code figures. For her report, she could take session and active-user trends from the dashboard, then use the Analytics API to see which individuals are active and which skills and connectors get called. Anthropic announced these usage analytics on April 9, 2026.